`MCPServers` is the field of `anthropic.BetaAgentNewParams` that lists the MCP servers a Claude Managed Agents agent declares in the Go SDK. Its type is a slice of `anthropic.BetaManagedAgentsURLMCPServerParams`, and each element gives a `Name` and a `URL`. The params struct is passed to the beta method `client.Beta.Agents.New`.

```go
agent, err := client.Beta.Agents.New(ctx, anthropic.BetaAgentNewParams{
    Name: "GitHub Assistant",
    Model: anthropic.BetaManagedAgentsModelConfigParams{
        ID: "claude-opus-5-6",
    },
    MCPServers: []anthropic.BetaManagedAgentsURLMCPServerParams{{
        Name: "github",
        URL:  "https://api.githubcopilot.com/mcp/",
    }},
})
```